Should a client erase partial output when a second model steps in during a streamed Claude API response? It should not, because the new model continues from the words already delivered, and the display can keep them and append what follows. For example, if `claude-opus-5-5` streamed some text before a refusal triggered the switch, that text stays. This is how a mid-stream handover works in server-side fallback, the beta feature (`server-side-fallback-2026-07-01`) for retrying refused requests on another model. Discarding text is required only if the stop reason turns out to be `refusal`.